**Linting, bundling, splitting and joining API descriptions with Claude**

A user may ask Claude to lint an API description, bundle it, split it, join it, or apply decorators or overlays. One skill in the Claude marketplace's Redocly plugin is used for such requests. It covers Redocly CLI for Markdown docs and for four kinds of description: OpenAPI, AsyncAPI, Arazzo and Overlay. The name of the skill is `redocly-cli`.